A customer-support bot on Claude Sonnet 5.6 sometimes adjusts how hard Claude works and sometimes sends an operator note alongside. The developer wonders where in the conversation each entry is allowed.

On the Claude API, a mid-conversation `role: "system"` message with content has placement rules. It must follow a `user` message or an `assistant` message ending in server-tool use, it must be last or be followed by an `assistant` turn, and it cannot be `messages[0]`.

An effort-only message, with `content: []` and `output_config: {effort: ...}` under the beta `mid-conversation-output-config-2026-07-01`, is exempt from those rules when it stands alone and is accepted anywhere. The bot should still add it after everything already sent and keep it in place afterward. When the effort message sits next to a system message that has content, such as the operator note, the exemption ends and both must obey the rules.